An importer at a solar-installation company crashes on every record from employees' laptops, complaining that a required field is missing. The developer wrote one parser for all Claude Enterprise sessions returned by the Compliance API and made `status` mandatory after testing it on cloud Cowork sessions.

Local sessions, the ones that users run on their machines or in Claude add-ins, carry no `status`. Remote sessions, which run in the cloud, do have a status in their list endpoint. The fix is to make the field optional or to parse the two families separately.

For a local session, the list and retrieve endpoints return the owner (`user.id` and email address), organization, workspace, `product_surface`, `created_at` and `updated_at`. The importer can sort by those two timestamps and attribute each session to its owner. The calls use a Compliance Access Key with the `read:compliance_user_data` scope.